**Design note: controls that only managed settings can carry in Claude Code**

Our Claude Code rollout separates keys that repositories may set from keys that we must deploy centrally. The keys below have the `Managed` scope: they go only in the settings the organization deploys, and not in `~/.claude/settings.json`, `.claude/settings.json` or `.claude/settings.local.json`.

*Extensions.* `disableSideloadFlags` makes Claude Code reject the CLI flags that sideload plugins, subagents and MCP servers. A separate key, `disableDirectMcpSkills`, is the organization-wide switch for skills that come from MCP servers other than connectors, and it can turn them on or off.

*Desktop app.* Two keys cover desktop features. With `disableMobileSimulatorTools`, Claude's tools are blocked in the iOS Simulator pane. With `disableRemotePreviewScripts`, scripts are turned off in the HTML files developers open during SSH and WSL sessions.

*Windows.* `disableWindowsBashCommandSplit` prevents a long Bash command from being split into multiple arguments. It concerns Windows machines only.

*Sign-in.* `enforceAnthropicSignIn` demands one of two things: a claude.ai login on Anthropic's API, or an Enterprise Admin Console sign-in.

*Freshness.* `forceRemoteSettingsRefresh` holds startup until server-managed settings have been freshly fetched. That blocking applies in sessions that fetch server-managed settings, so we should not describe it as affecting every session.

Since none of these keys can be placed in a repository's settings, requests for them come to the platform team, which owns the managed deployment.